**How do I let Claude Cowork work with the tools my team already uses? And who decides what it can reach?**

You do it with connectors, which let Claude work directly with your systems. Add a connector for each tool that you want Claude to use, so two tools call for two connectors.

As for who decides, you control the permissions and the access.

Connecting tools is worth the setup step because Claude is more powerful when it works directly with your systems. In a competitive teardown, for example, it is part of the setup along with choosing a working folder and, optionally, adding the Product Management plugin.